**Assigning or moving users after Zoom breakout rooms have started**

Which assignment call to use in the Zoom Windows Meeting SDK depends on whether the breakout rooms are running. Preassignment ahead of the start belongs to the Creator role and `IBOCreator::AssignUserToBO`. During a running session, the Zoom plugin example (anthropics/knowledge-work-plugins) uses the Admin role instead. Adding someone new goes through `IBOAdmin::AssignNewUserToRunningBO(userId, roomId)`, while relocating an already-assigned user goes through `IBOAdmin::SwitchAssignedUserToRunningBO(userId, newRoomId)`.

```cpp
void SwitchUserRoom(IBOAdmin* admin, const zchar_t* userId, const zchar_t* newRoomId) {
    if (!admin) return;
    
    bool success = admin->SwitchAssignedUserToRunningBO(userId, newRoomId);
    std::cout << "[BO] Switch user room: " << (success ? "OK" : "FAILED") << std::endl;
}
```